**Walking the Ruby client down to the call that delivers a session event**

To deliver an event to a session with the Anthropic Ruby SDK, start at the client object and enter its `beta` namespace. From there go to `sessions`, and from `sessions` to `events`. The last segment is the one that is easy to mistype, since the verb carries a trailing underscore. Put together, the Claude API call for this job in Ruby reads:

```ruby
client.beta.sessions.events.send_
```

A reviewer checking Ruby code that sends session events should look for exactly that ending, `send_`.